**Q: I found an MCP server on a subregistry that I think shouldn't be listed. Does the MCP Registry's moderation policy cover that, and who do I ask?**

The MCP Registry moderation policy covers one place only: the official Model Context Protocol registry at `registry.modelcontextprotocol.io`. A subregistry, meaning a downstream registry such as the GitHub MCP Registry, is outside its scope and may run a moderation policy of its own. The rules there can therefore differ from the official registry's rules. For a question about content that appears on a particular subregistry, contact that subregistry directly rather than the maintainers of the official MCP Registry.